`updated_at`, an attribute of each workspace in the Anthropic Terraform provider's `anthropic_beta_claude_tag_slack_workspaces` data source, is the time Claude Tag's record of the Slack workspace last changed. Every change to a setting moves it. It can also move when something changes that no response holds, so a later value is a signal to read the workspace again and is not proof that a setting changed. Attaching or detaching a Bundle does not by itself move the timestamp.